**I've just started AI Fluency for Creative Work on Claude Academy. When it talks about production constraints, does that just mean my budget?**

No, the term is broader than that. In the Production Lens, the course's tool for analyzing how creative work gets made, Production Constraints are the baseline costs of making that work. There are three of them: Time, Effort and Resources. One of the lesson's stated goals is that you can break your own work's costs into those three categories. Production Constraints form one half of the Production Lens. The other half, Technological Complexity, covers how technology acts on Time, Effort and Resources, so naming the three costs gives you the baseline against which a tool's effect can be judged.